The head setter at a climbing gym wants to look over what the route-planning agent has noted each week and fix mistaken grades. So far the developer's method has been to start a chat and ask the agent to recite its notes.

No session is needed. Memory stores in Claude Managed Agents (beta; collections of text documents, each addressed by a path) can be viewed and edited directly through the API, which suits review workflows, correcting bad memories, and seeding a store before any session runs. A review screen can begin with this Python call:

```python
page = client.beta.memory_stores.memories.list(
    store.id,
    path_prefix="/",
)
for item in page.data:
    print(item.type, item.path)
```

Items come back in a stable, server-defined order. Explicit beta headers should use `agent-memory-2026-07-22` (on Amazon Bedrock, `managed-agents-2026-04-01` instead). Don't send both; combining them returns a `400` error.